**Choosing which processes share Claude Code's memory cap**

On Linux and WSL, the `CLAUDE_CODE_TOOL_MEMORY_LIMIT` cap can cover more than Bash, PowerShell, and Monitor commands. It can include local MCP servers (`mcp`), language servers (`lsp`), hook commands (`hooks`), plugin commands (`plugin`), helper commands like `git` (`helper`), and child Claude Code processes like teammates (`agent`). You name the kinds to exempt, separated by commas, and the rest are capped, apart from permission-gating hooks and their MCP servers. Use `all-new` to cap just the three tools or `none` to cap all kinds; unrecognized names are ignored. The variable is `CLAUDE_CODE_TOOL_MEMORY_CGROUP_EXCLUDE`, from v2.1.246.

```bash
export CLAUDE_CODE_TOOL_MEMORY_CGROUP_EXCLUDE=all-new
```